# SDK-Based Context Compaction and the Workloads It Suits

An agent that calls tools for a long time fills its context window with results, drafts and intermediate reasoning. Context compaction replaces that accumulated history with a summary so the work can go on. The Claude Cookbook tutorial "Automatic context compaction", published November 24, 2025, describes the SDK-based form of the feature. It requires Python 3.11 or higher and the Anthropic SDK 0.74.1 or later, and it is configured with the `compaction_control` parameter.

The SDK tracks token usage on each turn. Once a configurable threshold is exceeded, it inserts a summary prompt as a user turn, has the model write a summary, clears the history and resumes from the summary alone. A long-running agentic workflow can therefore continue past the typical 200k token context limit. For Opus 4.6, the tutorial recommends server-side compaction instead, which needs no SDK-level configuration. The SDK-based approach remains useful with an older model, or when a different, cheaper model should write the summaries.

The shape of the work determines whether compaction helps. Sequential processing, in which an agent handles one item after another, is an ideal fit, and so are batch operations over hundreds of items that do not depend on each other. Multi-phase workflows also qualify when each phase can sum up its progress before the next one starts, because the later phase then builds on the summary rather than on raw details.

Length matters as well. A task that finishes within 50k-100k tokens gains nothing from compaction and only pays for unnecessary overhead, so short tasks should run without it.